**A sync wait that times out on a self-hosted server**

A timeout while waiting for output files on a self-hosted Claude Managed Agents server can mean two things. The turn may have left the outputs unchanged, in which case no sync event arrives, or copying may be unfinished. The first case is why the wait should be bounded, for example at 5 minutes. The second is why you confirm all files are in hand prior to deleting the session. The awaited event, in preview under the `self-hosted-files-2026-12-09` beta, is `session.files_synced`.